The first company in Japan to obtain the AWS Generative AI Competency is identified in an Anthropic case study about a Claude solution implemented in Amazon Bedrock. That case study further described the company as the only one offering consulting and system integration services specific to generative AI. The company in question is Nomura Research Institute, the consulting and IT solutions firm known as NRI.